Drafting email for a Kajabi business is one of the jobs Claude can do once it is connected to Kajabi. For a broadcast there is `create_broadcast`; for sequences there are `create_sequence` and `add_sequence_email`; and newsletters have `create_newsletter` along with `create_newsletter_post`. All five belong to the tool list of the Kajabi connector in the Claude marketplace.